Six kinds of tool make up the connector table for finance and accounting work in Anthropic's knowledge-work-plugins repository: a data warehouse, email, an office suite, chat, an ERP / accounting system and an analytics / BI product. Plugin files refer to them, in that order, through the placeholders `~~data warehouse`, `~~email`, `~~office suite`, `~~chat`, `~~erp` and `~~analytics`, each standing in for the product the user has connected. The table belongs to the finance plugin and appears in `finance/CONNECTORS.md`.